**A teammate says you can never message a Managed Agents session at `requires_action`. Mine has async tools on and the message went through. Who's right?**

Your teammate has the general rule and you hit the exception. In Claude Managed Agents (beta), a session stopped with `stop_reason: requires_action` is waiting on the client and ordinarily accepts only settle events, so a steering `user.message` during an outcome (a rubric-graded task) gets a 400. With async tools, that steering message is usually accepted at `requires_action`.

"Usually" is not a guarantee, so keep handling for a 400. The exception is also narrow: it concerns the steering `user.message` at `requires_action`. Don't extend it to a chained `user.define_outcome` or to a session paused at `budget_reached`.